**`attestation.state` decides, since no end date is returned**

`attestation.state` tells whether an attestation shown in the Claude Compliance API Security posture response currently holds. `in_force` means it does, and `null` means the same, though `null` appears only on manual controls. The response carries no end date to compare against the clock. Starting at 00:00 UTC on its end date, an attestation is no longer in effect, and the state for a reached end date is `review_due`. An end date that was saved is stored as the attestation activity's `review_date`.